Is there a way to run Snapchat advertising from inside Claude, or would I have to switch back to a separate tool for that?

The Claude marketplace lists a plugin for this called Snapchat Ads by Markifact. Its stated purpose is creating, managing and reporting on Snapchat Ads in Claude, so it covers three kinds of work: setting up new advertising, looking after what is already set up, and pulling reports on it. The plugin works through what Markifact calls its Snapchat Ads MCP. Markifact's listing also says that every change waits for your approval.